Claude Sonnet 5.6 and Claude Haiku 5.5 are the two lower-priced models in the current Claude lineup.

| | Claude Sonnet 5.6 | Claude Haiku 5.5 |
| :---- | :---- | :---- |
| Base price per million tokens (input / output) | $2 / $10 | From $0.10 / $0.50 |
| Thinking | Adaptive (always on) | Adaptive |
| Reliable knowledge cutoff | October 2026 | June 2026 |

Each has a 1M-token context window, a 128K max output on the synchronous Messages API, and a Claude API default effort of `medium`. Adaptive thinking lets the model decide how much to think, steered by effort.